# Recipe: a custom tool that deletes something

**Goal.** Give a Claude Managed Agents session, created with `async_tools={"type": "enabled"}`, a custom tool that drops a staging database, using the Python SDK. With async tools a call can gain a result from elsewhere, since a script the agent wrote can send one if it has a credential the API accepts.

**Track answered calls.** Feed every event to this function. The linking field changes with the event type.

```python
closed: set[str] = set()

def note_result(event) -> None:
    if event.type == "user.custom_tool_result":
        closed.add(event.custom_tool_use_id)
    elif event.type in ("agent.tool_result", "user.tool_result"):
        closed.add(event.tool_use_id)
    elif event.type == "agent.mcp_tool_result":
        closed.add(event.mcp_tool_use_id)
```

**Gate the start.** For a call with `evaluated_permission` `ask`, send a `user.tool_confirmation`; it names the call with `tool_use_id`, as it does for built-in and MCP calls. Start the runner when the echoed confirmation has `result == "allow"` and the call isn't in `closed`.

**Trust your own record.** `approved` holds the IDs that this client allowed, and `send` posts one event to the session.

```python
def run(call) -> None:
    try:
        if call.evaluated_permission == "ask" and call.id not in approved:
            raise PermissionError("this client didn't approve the call")
        text, is_error = run_custom_tool(call) or "(no output)", False
    except Exception as error:
        text, is_error = f"{call.name} failed: {error}", True
    send({
        "type": "user.custom_tool_result",
        "custom_tool_use_id": call.id,
        "content": [{"type": "text", "text": text}],
        "is_error": is_error,
    })
```

An allow that came from somewhere else ends in an error result, with the database untouched. Every path sends a result, and the agent reads the failure wording.

**Check once more.** Inside `run_custom_tool`, your own function, test `call.id in closed` just before the drop and skip the drop if it is there. A result can appear while the tool prepares.